# Footnotes worth printing under a Claude spend dashboard

A dashboard built on the Usage and Cost Analytics API (beta, header `analytics-usage-cost-2026-08-24`) draws the same questions each month. Four footnotes answer them in advance. Each is followed by the platform behavior behind it.

**1. "Figures for closed months can still change."** No fixed date marks a month as final, and usage and cost can change later under the API's data freshness rules. Avoid a "final" badge. Rows that add up don't justify one, and neither does a `data_refreshed_at` timestamp (`dataRefreshedAt` in Java and PHP, `DataRefreshedAt` in C# and Go) that falls after the month ended.

**2. "If project amounts shift, check the organization total."** A different total means that usage and cost themselves changed. Some usage from before December 15, 2026 (UTC) can also move between projects, and such a move leaves the total as it was.

**3. "The 'no tag' bar includes spend from tagged chats."** This applies to charts of chat and session tags, whose values come from `tags.claude_apps`. A tagged chat or session still contributes to `null` rows in three cases: the app didn't send the tag with the usage, the cost is part of a claude.ai Research run, or the usage was in a project with no value for the tag. The last case holds even when the chat or session had a value before it moved there.

**4. "The 'no tag' bar also includes apps without tagging."** Usage from apps where members can't set tags has a `null` value. So does usage that happened in a project but has no project recorded.